**The `aws_agentcore_gateway` MCP server type**

`aws_agentcore_gateway` is the `type` of an `mcp_servers` entry in the beta Create Agent endpoint for Claude Managed Agents on Amazon Bedrock. It connects the agent to an MCP server through an Amazon Bedrock AgentCore gateway. The entry gives the gateway's ARN in `gateway_arn` and a `name` of 1 to 255 characters, which `mcp_toolset` configurations reference. Each server of an agent names a different gateway.

```json
{
  "type": "aws_agentcore_gateway",
  "gateway_arn": "arn:aws:bedrock-agentcore:us-east-1:123456789012:gateway/my-gateway-abcde12345",
  "name": "orders"
}
```